**Q: I've run binder campaigns before, and my first worry is always controls. Binder Gauntlet puts known binders and non-binders through the same screen, correct?**

Correct. Alongside its panel of miniprotein designs, a run of Anthropic's `binder-gauntlet` skill in Claude Code produces a validation dossier, and that dossier includes the same screen run on known binders and non-binders of the target. It holds three more things: a developability profile of every design shown against reference proteins, the candidates that were set aside with the reasons why, and a list of what was not checked. According to the guide, you can trace every number to the program that produced it. After that, the shortlist can go to the people who will express and assay the designs.